**Channel only**, a value of Claude Tag's **How should Claude work in channels with guests** setting, removes inherited access while a guest is in the Slack channel. Claude has no bundles, connections, repositories, or instructions from the workspace or the organization. What was set on the channel itself remains: a bundle attached directly to it, a connection set directly on it, and its own instructions. Guests can have Claude use the connectors and repositories that still apply. This behavior holds where the **New** Claude Tag version answers.